**`Failed to refresh OAuth token: the disk that holds the Claude Code config directory ... is full`**

This is the wording Claude Code uses in non-interactive mode (`-p`) and the Agent SDK when a login refresh fails because the disk holding the config directory, or your quota on it, is full:

```text
Failed to refresh OAuth token: the disk that holds the Claude Code config directory (~/.claude by default), or your disk quota on it, is full. Delete files you no longer need on that disk and retry; signing in again won't help
```

Free space on that disk, then rerun the script's `claude -p` command.